A computer science graduate has joined a biology institute and is unsure what his contribution should be. He could run existing software on biological questions to find something out, or he could design new methods himself.

Both paths have a name in the Intuition Pumps framework of the scientific-problem-selection skill, which ships in Anthropic's Bio-Research plugin. They are the two dimensions of the Theory/Computation pillar, one of three pillars alongside Perturbation and Measurement. Theory/Computation Logic means using computational tools to make discoveries, and the example given is applying AlphaFold to identify protein functions. Theory/Computation Technology means building new algorithms or models, such as developing machine learning architectures for biological data. If discovery with existing tools appeals to him, he sits in Logic, and if building methods does, he sits in Technology. The framework uses that preference to guide ideation.